A sheet-music annotation app lets orchestras choose a Claude model from a dropdown. Now that orchestras will pay for their own usage, the developer must check the dropdown against what can be billed that way.

Linked billing, the Claude API beta that charges usage to a customer's Claude organization, supports these models:

- **Fable:** `claude-fable-5-2`, `claude-fable-5-1`, `claude-fable-5`
- **Mythos:** `claude-mythos-5-2`, `claude-mythos-5-1`, `claude-mythos-5`, `claude-mythos-preview`
- **Opus:** `claude-opus-5-6`, `claude-opus-5-5`, `claude-opus-5`, `claude-opus-4-8`, `claude-opus-4-7`, `claude-opus-4-6`, `claude-opus-4-5-20251101`
- **Sonnet:** `claude-sonnet-5-6`, `claude-sonnet-5-5`, `claude-sonnet-5`, `claude-sonnet-4-6`
- **Haiku:** `claude-haiku-5-5`, `claude-haiku-4-5-20251001`

The developer compares each dropdown entry's model ID with this list and keeps the matching ones for orchestras that have linked. Two of the supported IDs end in a date, `claude-haiku-4-5-20251001` and `claude-opus-4-5-20251101`.